# Lab exercise: spot what two batched requests have in common

Study this Python program for the Claude Message Batches API, then answer the three questions. Prompt caching reuses prompt content marked with `cache_control`.

```python
import anthropic
from anthropic.types.message_create_params import MessageCreateParamsNonStreaming
from anthropic.types.messages.batch_create_params import Request

client = anthropic.Anthropic()

system = [
    {
        "type": "text",
        "text": "You are an AI assistant tasked with analyzing literary works. Your goal is to provide insightful commentary on themes, characters, and writing style.\n",
    },
    {
        "type": "text",
        "text": "<the entire contents of Pride and Prejudice>",
        "cache_control": {"type": "ephemeral"},
    },
]

message_batch = client.messages.batches.create(
    requests=[
        Request(
            custom_id="my-first-request",
            params=MessageCreateParamsNonStreaming(
                model="claude-opus-5-6",
                max_tokens=1024,
                system=system,
                messages=[{"role": "user", "content": "Analyze the major themes in Pride and Prejudice."}],
            ),
        ),
        Request(
            custom_id="my-second-request",
            params=MessageCreateParamsNonStreaming(
                model="claude-opus-5-6",
                max_tokens=1024,
                system=system,
                messages=[{"role": "user", "content": "Write a summary of Pride and Prejudice."}],
            ),
        ),
    ]
)
```

**Question 1. Inside `params`, what varies between the requests?**
Only the user message: `my-first-request` asks about themes and `my-second-request` asks for a summary. The model `claude-opus-5-6`, `max_tokens=1024` and the two-block `system` list match.

**Question 2. Why does the second `system` block carry the same marker in both requests?**
Hit odds improve when every request in a batch includes identical `cache_control` blocks and when requests share as much cached content as possible. Here a short instruction comes first and the full novel follows, tagged `{"type": "ephemeral"}`, so nearly all of the input is shared.

**Question 3. Is the second request certain to read the novel from the cache?**
No. The batch processes its requests asynchronously and concurrently, so cache hits come on a best-effort basis. Caching might reduce this batch's cost and processing time, but the reduction is potential rather than assured.